`artifact_version_id` is the single path parameter of the Download artifact content endpoint in the Claude API's Compliance API. Its type is string, and it names the specific artifact version whose content should be downloaded. The value replaces the placeholder in the route:

```
GET /v1/compliance/apps/artifacts/{artifact_version_id}/content
```

No other path parameter exists on this endpoint, so this one ID selects the version whose full text is returned.